Requests to `/v1/organizations`, `/v1/user_profiles` and `/v1/compliance` go to the Google Cloud project's organization endpoint and work without naming a workspace. Every other route needs one if the Python `AnthropicGoogleCloud` client is deriving its URL. The identifier has the form `wrkspc_...` and is supplied either through the environment variable `ANTHROPIC_GOOGLE_CLOUD_WORKSPACE_ID` or through the constructor argument `workspace_id`.